/grow-pipeline is a command in the Claude Small Business plugin that finds new prospects, writes outreach in the user's voice, and logs every touch in the CRM. It does so by running three other skills: lead-finder, outreach-composer and crm-autopilot. Skills of this kind run others in sequence and ask for the user's decision between steps. The plugin is available on Pro, Max, Ultra, Team and Enterprise plans.